**Q: The executive version of the Claude Code announcement seems thin. Should I add a feature overview and an FAQ before our CTO sends it?**

Leave those out, because the brevity is deliberate. The executive-sponsor variant in Anthropic's Claude Code communications kit is stripped to one ask: spend ten minutes installing Claude Code and running it on one real task. It has no feature tour and no FAQ.

The message gives the setup steps (Claude Desktop's Code tab or the terminal install), then suggests the bug you've been putting off or "walk me through how [module] works." The executive's job is to make that ask land the same day. The standard org-wide announcement and the `#claude-code` channel handle the how.